**Is human review the gold standard for evals?**

We were going to have reviewers score every Claude response in a large eval, since people can judge anything. Any reason not to?

Speed and cost. The Claude Cookbook recipe "Building evals" (March 3, 2024) describes human grading as a person looking at the model-generated answer, comparing it to the golden answer (the reference answer), and assigning a score. It agrees with part of your reasoning: human grading is the most capable method, because it can be used on almost any task. It is also extremely slow and expensive, particularly when the eval is large, as yours is. The recipe's advice is to mostly avoid designing evals that require human grading if you can help it.